**`state` of a telemetry destination**

`state` tells whether a Claude API telemetry destination, an OpenTelemetry endpoint registered for an organization, receives deliveries. Its `type` is one of two values. With `enabled`, the destination receives the spans of the workspaces that it covers. With `disabled`, the API delivers nothing to it, and the spans produced during that time aren't delivered later.

```json
"state": {
  "type": "enabled"
}
```